**Questions and answers: what an estimator can trace in quote-build**

These answers describe the cost buildup of the quote-build skill, part of Anthropic's Claude for Manufacturing plugin.

*Where is the margin?*
It is on its own line, always, applied on top according to the configured rules. The skill forbids hiding it in another line. Margin tucked into material would be invisible to both the estimator and the manager, and the estimator needs the exact room available when negotiating with a customer.

*Can machine time differ from the hours behind labor?*
No. The machine and burden line multiplies machine time by a rate that covers the machine's cost of ownership, and the time is the very setup and run hours that the labor line used. A second estimate is never made. The rate cites its source, and the time cites its rung on the skill's hours ladder.

*What can be traced when a buyer has awarded vendor work?*
Where the `supplier-quote-request` skill ran a sourcing event for the outside processing line and the buyer recorded a decision, the line is called *sourced*. It is priced from the awarded break in the selection record, whose contract is `shared/contracts/supplier-bid.md`. Five citations go on the internal sheet: supplier, `bid_ref`, bid date, `decided_by` and `decided_at`.

*Does the customer learn who the supplier is?*
The customer quote leaves out both the supplier's name and the supplier's price.

*Why does vendor lead time matter?*
Vendor steps such as heat treat, plating or coating are frequently the constraint on the promised date rather than the machining. The added lead time is noted on the line, and for a sourced line the production lead time enters the date check.